The workspace is the isolation boundary for custom Skills, the Agent Skills that developers upload to Claude Platform. A multitenant product built on the Skills API should create one workspace per tenant and store each tenant's Skills there. With that layout, a tenant's Skills have hard isolation from those of every other tenant. On Claude Platform on AWS and on Claude Models on Google Cloud (Anthropic managed), the cloud provider's IAM controls workspace access, so review those rules before relying on workspaces for separation.